`IMeetingParticipantsCtrlEvent` is the Zoom Meeting SDK interface a bot implements to handle participant events. The meeting-bots guide in the partner-built Zoom plugin (anthropics/knowledge-work-plugins) overrides three of its callbacks: `onUserJoin`, `onUserLeft` and `onHostChangeNotification`. In `onUserJoin` the guide loops over the list of user IDs, looks each up with `GetUserByUserID(userId)`, logs the name, and subscribes to that user's video if needed.

```cpp
void onUserJoin(IList<unsigned int>* lstUserID, const wchar_t* strUserList) override {
    for (int i = 0; i < lstUserID->GetCount(); i++) {
        unsigned int userId = lstUserID->GetItem(i);
        auto userInfo = m_participantsCtrl->GetUserByUserID(userId);
        log("User joined: " + userInfo->GetUserName());
        subscribeToUserVideo(userId);
    }
}
```